In a Claude API tool loop, the moment of prompt caching is the request that returns tool results to Claude. At that point the history, with its thinking blocks, goes into the cache. If blocks are later stripped or dropped, the loss can be greater when they were spread between the tool calls. That arrangement of reasoning between calls is called interleaved thinking.